An engineering lead at a language school is writing a handover note for a new hire who will look after the browser-based video classroom. The note needs three things: where to read the documentation, what to install, and where the project lives on GitHub.

The classroom uses the Zoom Video SDK UI Toolkit for Web, a pre-built, low-code video chat UI powered by Zoom Video SDK. The Zoom plugin in anthropics/knowledge-work-plugins gives all three locations. Official docs are at https://developers.zoom.us/docs/video-sdk/web/ui-toolkit/. The npm package is `@zoom/videosdk-zoom-ui-toolkit`, with its page at https://www.npmjs.com/package/@zoom/videosdk-zoom-ui-toolkit. On GitHub, the repository is `zoom/videosdk-zoom-ui-toolkit-web`.

The new hire installs the package with this command:

```bash
npm install @zoom/videosdk-zoom-ui-toolkit --save
```

The repository name ends in `-web`, while the npm package name does not, so the lead copies each one into the note exactly.